**The `domain` field of `BetaTunnel`**

`domain` is the field of a `BetaTunnel` object, the Claude API's representation of an MCP (Model Context Protocol) tunnel, that holds the hostname Anthropic assigns to the tunnel. It determines routing: MCP server URLs whose host is a subdomain of this value are routed through the tunnel. The field belongs to the Tunnels API, which is in research preview, requires `anthropic-beta: mcp-tunnels-2026-06-22`, and may change without a deprecation period.